**`BetaManagedAgentsTextBlock.Type.TEXT` doesn't exist in my Java project anymore. What value am I supposed to give `.type(...)` on the builder?**

None. Delete the whole `.type(BetaManagedAgentsTextBlock.Type.TEXT)` call. In v3 of Anthropic's Java SDK, the first version to use Claude API version `2026-10-21`, a required field that has only one possible value is a `JsonValue` that the builder sets for you:

```java
BetaManagedAgentsTextBlock block = BetaManagedAgentsTextBlock.builder()
    .text("Hello Claude!")
    .build();
```

With `type` handled, `text` is the only required field remaining on this beta Managed Agents class. A class left with one required field gains a factory method that takes it, so `BetaManagedAgentsTextBlock.of("Hello Claude!")` is also valid.